**`next_page` when totaling one run's tokens**

`next_page` drives the paging needed to measure a workflow run (one execution of an agent-written program) in Claude Managed Agents (beta). List the session's threads, send each response's `next_page` back as `page`, and stop when it is `null` or missing. From the collected threads, keep those carrying the run's `workflow_run_id`, drop any without `usage`, and add up the token counts in `usage`. In Python, with the threads as parsed JSON:

```python
counted = [
    t for t in threads
    if t.get("workflow_run_id") == run_id and t.get("usage")
]
```